Automating over 50% of support cases while holding customer satisfaction at 90%+ is one outcome that Anthropic reports in a customer case study. The same account lists a gain of more than 30% in cases solved per hour, a reduction in escalations of over 50%, and a 20% rise in customer satisfaction alongside lower support spend. All four figures belong to Assembled Assist, the support product that Assembled runs with Claude.